**capacity-plan**

`capacity-plan` is a skill in the Operations plugin for Claude. It plans resource capacity, and its marketplace description names two parts of that work: workload analysis and utilization forecasting. The listing says to use it in situations such as heading into quarterly planning, or when the team feels overallocated and the numbers are needed.